**Why `Read` results have different shapes (Python Agent SDK)**

Text, images, notebooks and PDFs do not produce the same result structure when Claude reads them through the Python Agent SDK. To tell the structures apart, a program looks at the `type` key in the `Read` tool's output. It will find `"text"`, `"image"`, `"notebook"`, `"pdf"` or `"parts"`, and on Claude Code versions earlier than v2.1.317 it may also find `"file_unchanged"`.

```python
# output is the Read tool's output dict
kind = output["type"]
file_info = output["file"]
```